An application updates its `system` prompt on turn five, then sends back thinking blocks that Claude Mythos 5.2 wrote on turn two. Content placed before those blocks no longer matches what existed when the model produced them, so the request fails the Claude API's prefix check. The same edit fails on Claude Fable 5.2. In both cases the API answers with a 400 error, and you can recognize it by its message: `The block is bound to a different conversation`.